**I've got a folder of CSV exports I'd like my agent to analyze. It's a Claude Managed Agents session on Amazon Bedrock. Do I upload them somewhere first and pass file IDs?**

There's no Files API for Claude Managed Agents on Amazon Bedrock (beta), so that upload step doesn't exist. When you create a session, it names the files and folders it should use.

Those files and folders can be in the sandbox, the place where the agent's built-in tools run. When the sandbox is Amazon Bedrock AgentCore Runtime, they can also be in Amazon S3 buckets. For your CSV exports, either place the folder in the sandbox or, on AgentCore Runtime, put it in a bucket, then name it in the new session.